A turn that ends with the request never sent, in a Claude Code session you're steering remotely, can come from a prompt nobody answered. Under Remote Control, some forwarded dialogs close at a deadline set by `dialogExpiry`, and the consent prompt for Fable usage credits can be among them. Its closing stops the turn instead of letting the request go out, so respond to it before the deadline passes.